**Counting the people who installed a plugin**

Measuring how far a plugin has spread in an organization means counting the distinct users who installed it. For a single day, the Claude API reports the users who installed it that day. For a range selected with `starting_date`, it counts distinct installers exactly over the entire window and does not add daily figures, so someone who installed on two different days is counted once. Code that reads the value must accept null as well as a number. The field is `install_count` in the response rows of Get Plugin Usage (`/v1/organizations/analytics/plugins`).